Most requests to a code-review bot finish promptly, but a few each day hang long enough that engineers complain. The developer's instinct is to shorten the prompt for every request.

When a few Claude API tasks are far slower than the rest, the first step is finding out why, because the typical wait and the slow tail respond to different levers. The cause then selects the fix.

If the slow reviews are long work, such as huge pull requests, the levers are limits and signals. If they come from variance, hedged requests fit: a second attempt is sent once a task reaches a deadline. If they are stalls, the developer looks at retry settings and rate-limit headroom, and moves compaction off the user's path. The application's timing logs and code are unbilled places to start looking for the cause.